**Q: I've shipped a few video apps, and I'd like a quick symptom-to-cause map for the Zoom UI Toolkit before I start digging through logs. Does one exist?**

The "Fast Decision Tree" in the UI Toolkit 5-Minute Preflight Runbook does this. The runbook belongs to the partner-built Zoom plugin in anthropics/knowledge-work-plugins, and the tree has three branches. When a session won't join, suspect an invalid or missing JWT (the Video SDK JSON Web Token) or bad session config. When the UI is partially broken, look for missing CSS or unsupported feature config. When the app works locally but fails in production, the likely cause is a basePath or proxy mismatch, basePath being the URL prefix the app is deployed under.